Check for reasons to wait is the step that begins the setup of a linked cloud account on Claude Platform. Data retention is a matter to plan for before linking. Contact your Anthropic account team first if the AWS account, Google Cloud project, or Azure subscription already has zero data retention (ZDR) or a data retention exemption, or if you offer ZDR to your end customers.